# Worked example: extending a Zoom RTMS transcript app from meetings to webinars

Suppose a developer has a backend that receives meeting transcripts through Zoom Realtime Media Streams (RTMS), Zoom's service for live media, and now wants it to handle webinars. The guidance below comes from the `zoom-rtms` skill in the partner-built Zoom plugin of anthropics/knowledge-work-plugins.

**Starting point.** The existing app is the standard meeting setup: a General App using OAuth, triggered by the webhook event `meeting.rtms_started`. For transcription, the skill points to its AI Integration guide, which covers Whisper, Deepgram and AssemblyAI. Had the app been a recorder, the skill would have pointed to audio and video configuration and that guide's section on gap-filled recording.

**What to add.** Webinars work the same way as meetings, but the start event is `webinar.rtms_started`, and webinar event subscriptions and scopes have to be added. The skill's app setup lists these for webinar use:

```
webinar.rtms_started
webinar.rtms_stopped

webinar:read:webinar_audio
webinar:read:webinar_video
webinar:read:webinar_transcript
webinar:read:webinar_chat
```

**What not to change.** The developer might expect the webinar payload to carry a `webinar_uuid` and rewrite the handler to read it. The skill says otherwise: the payload still uses `meeting_uuid`, so the handler continues to read the field that it reads for meetings.

**What not to assume.** If the plan includes a separate stream for each audience member, it rests on something unconfirmed. According to the skill, panelist streams are the only ones confirmed available in webinars, and attendee streams may not be individual.